**We use Razorpay payment links a lot, and I also like to look back over our payouts. Does the Razorpay plugin for Claude have tools for both, and what are they called?**

It has two tools for each. The payment link tools in the Razorpay plugin for Claude are `fetch_payment_link` and `fetch_all_payment_links`. The payout tools are `fetch_payout_with_id` and `fetch_all_payouts`. The singular names follow different patterns: the payout tool ends in `_with_id`, while the payment link tool has no such suffix. These four tools correspond to two tasks that the Razorpay listing in the Claude marketplace describes, which are monitoring payment links and reviewing payout history from within Claude.